To keep responses small, the developer of a hiking-route planner changed the map tool: the process that draws elevation maps now saves each image online and hands back its address. Since then, every map result is rejected.

The planner uses self-hosted Claude Managed Agents, where workers are the processes that poll an environment for work and send back tool results. A worker can't return an image or a document by URL. When its tool result contains a `url` source, the server responds with a `400` error.

Remove the `url` source from the worker's tool results. User messages follow a separate rule: a `url` source there loads if the server calls the Claude API with no model gateway, but that allowance doesn't extend to what workers return.